A Claude Managed Agents (beta) session can go back to `running` after a failed turn even though your client sent nothing. The trigger is an unread result: a workflow run, which executes a multi-agent program written by the agent, has ended, and the agent still has to read what it produced. The server begins that turn itself, and your client should hold on for the following idle. This can happen after an idle whose stop reason is `retries_exhausted`.